**Unreadable tags and failed requests**

*Experienced with the Claude Enterprise Compliance API, but new to session tags. What should my error handling expect if the tags on a single remote session can't be loaded?*

Expect the request to fail as a whole. Remote sessions, the ones that run in the cloud, carry user-set tags in a `tags` object on both the list endpoint and the messages endpoint. When the API is unable to read the tags of even one session, it answers the entire request with a 503 error, so you get no partial result to work from.

Retry the same request with backoff, the way you would handle a 500 Internal Server Error from the Compliance API.